When a specific symbol cannot be found in the crawled Flutter reference for the Zoom Video SDK, the suggested step is a targeted recrawl for missing pages. A gap is possible because a single page-level error occurred, out of a very large set, before the reference crawl finished. The crawled location, `sdk/custom/flutter/index.html`, had been found by following docs links. These details appear in the Video SDK Flutter troubleshooting notes of the partner-built Zoom plugin for Claude in the anthropics/knowledge-work-plugins repository.